**Web and MCP settings don't govern URL-sourced images and documents**

The web and MCP settings of a self-hosted Claude Managed Agents server have no authority over images and documents sent by URL. The Claude API can load such content from any site, and switching web tools off doesn't change that. Because a URL can carry data to the site that it names, inspect the URLs in messages from untrusted sources before you send those messages to a session.